The organization's usage and cost data, every user profile in the account, and each agent and environment can all be read by a principal with wildcard read access on Claude Platform on AWS. So can the organization's Activity Feed, on the condition that the Compliance API is on. The same access extends across every workspace to memory store contents, session conversation history, batch results, skill contents and file contents. It comes from the `Get*` and `List*` grants in `AnthropicReadOnlyAccess`, `AnthropicInferenceAccess` and `AnthropicLimitedAccess`.